**Beta products a HIPAA-ready Enterprise organization cannot use yet**

Some Claude Enterprise features are usable in a HIPAA-ready organization even though Anthropic's Business Associate Agreement (BAA) doesn't cover them. Three beta products go further: members of HIPAA-ready organizations have no access to them so far, and the BAA excludes them as well. The products in this group are Claude Docs, Claude Slides, and Claude Design.